A Workload Identity Federation profile is a named configuration file that can authenticate four tools: the Claude SDK, the `ant` CLI, Claude Code, and the Claude Agent SDK. The last two need no extra setup, because they resolve the active profile in the same order (`ANTHROPIC_PROFILE`, then `<config_dir>/active_config`, then `default`). Profiles let a team ship federation parameters in a container image or change environments without editing code.